**What's a careful command sequence for syncing Claude Managed Agents files with the `ant` CLI?**

Preview first, then apply:

```sh
ant apply --dry-run -v agents/<name>.md environments/<name>.yaml
ant apply agents/<name>.md environments/<name>.yaml
```

The dry run prints the full plan with every field and changes nothing. The second command asks before creating, and running it again after an edit updates the resources.

Name each file individually. Given `.` or a directory, `ant apply` walks it and also creates anything else that looks like a resource, such as a Claude Code plugin's `agents/*.md` or `skills/*/SKILL.md`, which may be files nobody has reviewed as Managed Agents definitions.